**How many kinds of parent a Notion object can have**

Five kinds of parent cover the places a Notion object can sit, according to the notion-api skill's API reference in the claude-tag-plugins repository from Anthropic. A database row belongs to a data source, a data source belongs to its container database, a sub-page or inline database belongs to a page, a nested block belongs to another block, and a top-level object belongs to the workspace. In that order, the `type` values of the `parent` object are:

```
data_source_id
database_id
page_id
block_id
workspace
```